**Q: After upgrading the Claude Agent SDK for TypeScript, I'm seeing results with an empty `result` and `num_turns: 0` when several subagents report back. Did those reports fail?**

If the session runs in auto mode and those reports were queued, this pattern is the designed behavior. Version 0.3.321 changed queued subagent reports in auto mode so that they share one model call. Each report still keeps its own message and its own result. However, every report except the last ends in an empty `result` with `num_turns: 0`.

With three queued reports, for example, the first two end with an empty `result` and `num_turns: 0`, and only the third does not. Code that treats an empty `result` as a failure needs to allow for this case.